**One source member is an array**

A parser that reads where each Claude Tag setting of a Slack channel comes from has to handle two shapes. In the example response of the Claude API's beta Get Slack Channel endpoint, the entries for `enabled`, `environment_id`, `guest_policy`, `model` and `reply_mode` are each one object like `{"slack_channel_id": "...", "type": "slack_channel"}`. The sixth entry wraps objects of that form in an array, and that exception is `sources.instructions`, within the `sources` object.